In Anthropic's Small Business plugin, the report-pack skill pairs an owner's report pack with a pulse, a short context snapshot covering cash, sales trend, pipeline, a watch list and the one thing needing attention. Report-pack tells Claude not to recompute the pulse numbers. Those numbers are owned by the `business-pulse` skill, and leaving them there means there is one set of figures.